`disable_parallel_tool_use: true` is the Claude API's setting for turning off parallel tool use. It is not supported with programmatic tool calling, the feature that lets Claude call your tools from code running in a code execution container. That feature requires code execution tool version `code_execution_20260120` or later, and this setting counts among its feature incompatibilities.